**Where an API key goes in Claude Tag**

An admin who needs Claude to call an authenticated API from a Slack channel might consider pasting the key into the environment variables of the channel's environment. Claude Tag credentials must stay out of there: the values are readable by all sessions on that environment, and Claude is able to print them. The alternative keeps the secret outside the session's sandbox and adds it, at the network layer, to requests that match. That mechanism is a connector.